**Q: Our travel app is getting a baggage help box and a trip chat. I assume we have to pick one retrieval approach for the whole app. Search first, or let Claude search?**

The choice is usually made per feature, based on the questions that feature gets. Ask whether one search can find everything those questions need. If it can, have your app search first, which is faster because it takes only one request to the Claude API. That fits the baggage box and questions like "Can I bring a second carry-on?" If it can't, give Claude a tool that searches your help articles, so answers cover the whole question. That fits the trip chat, where "My flight was canceled. Can I get a refund, and does my hotel booking change too?" spans more than one topic.